Sam maintains an open-source parser whose repository already has an `AGENTS.md`, a markdown file of project instructions for AI coding agents. He assumes that adopting Claude Code means copying everything into a second file and keeping the two in sync.

Claude Code can load a project's AGENTS.md files in place of CLAUDE.md, its own file of persistent instructions. When the repository has an `AGENTS.md` and no CLAUDE.md, Claude reads it as the project instructions. Reading it directly requires Claude Code v2.1.277 or later.

To change this behavior, Sam opens `/config` and adjusts the **Project instructions** setting, which can make Claude read both files or only `CLAUDE.md`. In some sessions Claude can't read `AGENTS.md`; for those, he imports it from a `CLAUDE.md` instead.